Marisol runs a small catering business, and her shared folders are a mess of menus, quotes, and old drafts. She wants an assistant that can dig up last spring's wedding quote, write a new one, and tidy away the leftovers.

The Google Drive connector for Claude covers much of this. Once it is connected, Claude can search her Drive, read the files it finds, and make changes there, such as creating, sharing, moving, or trashing a file. She can ask Claude to find the old quote and create a new file with the updated version.

The cleanup has a limit. Google restricts what the connector can change, so Claude may not be able to rename, share, move, or trash a file that it didn't create. Marisol's old drafts fall into that group, so she should move or trash those in Google Drive itself.